**`items.tools.agent_toolset_20260401.configs.write`**

`items.tools.agent_toolset_20260401.configs.write` is the nested schema for the `write` tool's configuration in the `anthropic_beta_agents` data source of the Anthropic Terraform provider. The provider is in public beta and manages an Anthropic organization and its Claude Managed Agents resources as code. The block has two attributes, both read-only: `enabled`, a Boolean, and `permission_policy`, described as the "Permission policy for tool execution."

```
items.tools.agent_toolset_20260401.configs.write
  enabled            (Boolean, read-only)
  permission_policy  (Attributes, read-only)
```